**Tunnels API: required headers**

The Tunnels API manages tunnels for MCP Tunnels, the private beta feature that connects Claude to MCP servers in a private network. Organizations can call it directly when they build custom provisioning workflows. Every request must carry three headers: a bearer token, the API version and the beta identifier.

```shell
-H "Authorization: Bearer $API_TOKEN"
-H "anthropic-version: 2023-06-01"
-H "anthropic-beta: mcp-tunnels-2026-02-24"
```

Here `$API_TOKEN` is a shell variable that holds the API token.